Finding the common complaints across Etsy reviews, or simply learning what customers say, calls for a summary of the reviews as a group. One skill in the Review Replies for Etsy plugin, available in the Claude marketplace, provides that summary: the things buyers praise, the things they complain about, and the fixes needed in the packing or the listing. Its name is review-patterns.